If Anthropic's Messages API answers with a non-success HTTP status, the Rust chatbot from the Model Context Protocol (MCP) client tutorial produces an error that shows the status together with whatever text the API sent back. The body is read before the status is tested, which makes it available for the message. The check lives in the `request_model` method and ends in a `bail!` call:

```rust
if !status.is_success() {
    bail!("Anthropic request failed with {status}: {body}");
}
```